Failing `gh` commands call for three checks: whether the GitHub CLI is installed, whether it is authenticated, and whether the repository has a GitHub remote. On macOS, `brew install gh` handles the installation, and installation instructions are also available at https://cli.github.com/. Running `gh auth login` handles authentication. These steps appear under "GitHub CLI not working" in the troubleshooting part of the README for Anthropic's Code Review Plugin, whose `/code-review` command reviews pull requests.